**Writing one wrapper that enables Claude betas on several clouds**

*What's the most portable way to send them? I'd like as few branches as possible.*

Send a single `anthropic-beta` header with the names separated by commas:

```
anthropic-beta: thinking-binding-controls-2026-08-01,mid-conversation-tool-changes-2026-07-01
```

The Claude API, Claude Platform on AWS, Microsoft Foundry, Google Cloud and Claude in Amazon Bedrock (`bedrock-mantle` endpoints) all take betas in this header. One header matters because Google Cloud reads only one `anthropic-beta` header and ignores any others.

You need one branch: Amazon Bedrock's InvokeModel API reads betas from the `anthropic_beta` array in the request body. The names need no translation, since they are identical on every platform that accepts them. Acceptance does vary, though, so a given beta may be unavailable on some of your platforms.